If you edited a Claude Science `.tex` file that Claude made on your own compute and no new PDF appeared, ask Claude for one, because your changes were saved but not compiled. For other files, finishing the edit both saves the document and compiles a fresh PDF. In either case, on Enterprise plans or for a file that opens with an **Edit** button, the control that ends the edit is **Done**.